Reading the IP allowlist, or replacing it, from Anthropic's command-line tool depends on a release dated 2026-12-09. That update also started storing the account ID alongside the saved login, and it extended Admin API coverage to three resources: Connectors, Connector Requests and Connector Request Blocks. The release in question was `ant` version 2.18.0.